An organization that uses an AI system under its own authority, other than for personal non-professional purposes, holds the role said to be most common inside companies: deployer. If it instead builds the system or commissions its development, then places it on the EU market or puts it into service bearing its own name or trademark, it is a provider. These distinguishing tests for EU AI Act roles, subject to lawyer verification against the current Act, appear in the ai-inventory skill of the ai-governance-legal plugin in Anthropic's claude-for-legal repository.